**Test plan: staging checks for a Managed Agents webhook receiver**

These cases exercise a receiver for Claude Managed Agents webhooks. Before running them, subscribe the endpoint to every type named below in Console under Manage -> Webhooks, because an event reaches only endpoints subscribed when it is emitted. Compare sets of events, deduplicated on the event `id`, and ignore arrival order.

| # | Action | Expected webhooks |
|---|---|---|
| 1 | Update an environment, changing one field | `environment.updated` |
| 2 | Update it again with identical values | none |
| 3 | Archive the environment | `environment.archived` |
| 4 | Archive it a second time | none |
| 5 | Delete the archived environment | `environment.deleted` |
| 6 | Publish a new agent version | `agent.updated` |
| 7 | Update an agent without creating a version | no `agent.updated` |
| 8 | Rename a session | `session.updated` |
| 9 | Edit a deployment's schedule | `deployment.updated` |
| 10 | Trigger a deployment run manually | no `deployment_run.*` event |
| 11 | Archive the agent behind a deployment | `agent.archived`, `deployment.archived` |
| 12 | Archive a vault that holds credentials | `vault.archived`, `vault_credential.archived` |
| 13 | Delete a vault holding two credentials | `vault.deleted`, two `vault_credential.deleted` |
| 14 | Delete a memory store holding ten memories | one `memory_store.deleted` |

Repeat cases 3 to 5 with a memory store; the pattern is the same, using `memory_store.archived` and `memory_store.deleted`. Repeat case 11 by deleting the agent, which also results in `deployment.archived`.

Cases 13 and 14 are deliberately adjacent. A vault deletion announces each credential, whereas a memory store deletion removes its memories and memory versions with no per-memory events.

Case 10 has a counterpart that needs patience: wait for a scheduled run and expect `deployment_run.started`, plus `deployment_run.succeeded` if a session was created or `deployment_run.failed` if not.